**Q: Just give me a prompt that turns interview transcripts into a findings doc in Claude Cowork.**

Claude Academy recommends this one:

```
Synthesize the interview transcripts into a research findings doc. Cluster the observations into 5-7 themes, name each plainly, support each with 2-3 verbatim quotes attributed to participant ID, and end with the open questions the team still needs to answer.
```

Run it in Claude Cowork with your study folder selected as the working folder, that is, the folder holding your transcripts, discussion guide and participant roster, which you've given Claude access to in the Claude desktop app. Claude writes the findings doc back to that folder. The prompt doesn't need the Design plugin; it works whether or not the plugin is added.